**Does token counting use the same IAM permission as sending messages on Claude Platform on AWS?**

*My role can send messages to Claude. I assumed counting tokens came with that, since it's under the same path. Does it?*

It doesn't. Claude Platform on AWS controls access with AWS IAM, and each API route maps to an action in the `aws-external-anthropic` namespace. `POST /v1/messages` requires `aws-external-anthropic:CreateInference`. `POST /v1/messages/count_tokens` requires a different action, `aws-external-anthropic:CountTokens`, even though its path sits under `/v1/messages`. An application that counts tokens before sending a request needs both actions.

For auditing, CloudTrail classifies both as Data events, its category for high-volume, data-plane operations, rather than as Management events, which cover control-plane operations.